**Planning to load 60 messages and two outcome definitions into a Claude Managed Agents session at creation. Any problem with that?**

That plan breaks two rules. In Claude Managed Agents (beta), `initial_events` is the optional list of events sent to a session when it is created, and it holds a maximum of 50 events, so 60 messages exceed the cap. It also allows at most one `user.define_outcome` event, and including a second makes the create request fail with a 400 status.

The event types themselves are fine: `user.message` and `user.define_outcome` are the only two that `initial_events` accepts. Cut the list to 50 events or fewer in total, with no more than one `user.define_outcome` among them. Validation is all-or-nothing, so a rejected request leaves you with no session.